A journalist covering AI in elementary schools is curious about vendor decisions. When a company builds a tutor for young children, does it look only at test scores for the underlying model, or do other things count as much?

In Amira Learning's selection of Claude for its AI reading tutor, Amira, safety was equally important as performance, according to Anthropic's case study. Ran Liu, Chief AI Scientist at Amira, said, "We know Anthropic prioritizes safety and accuracy in their models."

Language ability was another factor. Liu explained, "Claude has consistently performed well with language tasks, making it well-suited for the dialogues that power comprehension tutoring in Amira." Those dialogues are conversations in which Amira asks students questions about passages they have read.